**A resume check that survives new values**

Logic such as "resume unless the type is `unavailable`" is unsafe with Claude's Resumable Messages beta. A refusal can bring a third type, `available_on_other_model`, and types that don't exist yet may be added. The dependable test is a positive one: resume when the type is `available`, which is the case that supplies a token. The object to read is `resumption` inside the response's `stop_details`, written `stop_details.resumption`:

```json
"stop_details": {"type": "max_tokens", "resumption": {"type": "available", "token": "..."}}
```